Claude Fable models can run browser and desktop agents through the browser and computer use SDK toolsets, a beta feature of the Python and TypeScript SDKs, on nearly every supporting platform. For Claude Fable 5.1 and Claude Fable 5, the only platform missing is Microsoft Foundry (hosted on Azure). Claude Fable 5.2 has a second gap: besides Azure-hosted Foundry, Amazon Bedrock leaves it out. Claude Platform on AWS lists all three versions.